Unless a comprehensive search has already run and the search turned up nothing, the first recommendation after a patent triage is a full freedom-to-operate study carried out by patent counsel. The matter is directed to whichever patent outside counsel the practice profile, `~/.claude/plugins/config/claude-for-legal/ip-legal/CLAUDE.md`, names. Both points are built into the memo template of `fto-triage`, a skill within the ip-legal plugin of Anthropic's claude-for-legal repository.